An IT administrator at a logistics firm is documenting an old 2024 integration. The notes show that a colleague hesitated to leave a lightweight model, believing it the quicker option, even though drivers wanted to submit photos.

The comparison in question was Claude Instant 1.2 versus Claude 3 Haiku, both older models. According to a reference answer in the Claude Cookbook's retrieval augmented generation (RAG) guide of July 2, 2024, Claude 3 Haiku was faster, more performant and more intelligent than Claude Instant 1.2. It also had vision capabilities and more up-to-date training data.

The colleague's assumption was the same error that the guide's judge, Claude 3.5 Sonnet, penalized: a generated answer implying that Claude Instant 1.2 was faster was marked incorrect. Of those two models, Claude 3 Haiku fit the photo requirement. The comparison dates from 2024 and says nothing about current models.